Tobias can see his merge request in GitLab, yet Claude Code tells him `Claude Code found no open`. He had typed `/steward`, which asks Claude to keep working on a merge request or pull request that's already open.

Claude Code needs the branch to have exactly one open merge request or pull request. It must have been opened by the account of his saved token, and it can't come from a fork. Tobias's goes into `staging`, a different branch from the one named in the message, so he types `/ship stop` and then `/steward origin/<branch>` with his target:

```
/ship stop
/steward origin/staging
```

If the target weren't the problem, he would either open a merge request into the branch that the message names or close the extra ones. The message can also appear when `/ship` starts.